A trust boundary, such as one user of your product, is the unit to consider isolating when self-hosted Claude Managed Agents sandboxes (beta) run untrusted code. Provisioning a separate workspace and environment per boundary limits each environment service key to that boundary's sessions, whereas the key of a shared environment reaches every session in it. On Claude Models on Google Cloud (Anthropic managed), the worker's IAM role spans every workspace in the project, so use a separate project for each untrusted workload there.